**Running the prefix check failure test ahead of a cutover**

The prefix check failure test finds mid-conversation edits that Claude Fable 5.2 would reject with a 400 error. Run it against the model you use now, Claude Fable 5.1 or Claude Opus 5.5, before production traffic switches; with an unpinned MCP connector tool list, repeat it on `claude-fable-5-2`. Conversations started on either earlier model can carry on with Claude Fable 5.2, though one whose `system`, `tools` or earlier messages were changed can hit that error.